Zero data retention, once AWS confirms it for Claude Opus 5.6 on Amazon Bedrock, means that this one model needs no Amazon S3 bucket. The confirmation shouldn't be read as a statement about the rest of the models on Bedrock. An organization setting up Enterprise Frontier Safeguards (EFS), which is a beta on Bedrock, asks AWS before it uses any other model without a bucket of its own.